**Worked example: trimming an agent that analyzes market data**

An agent on the Claude API searches the web, fetches pages, runs calculations in the code execution tool, and consults the advisor tool, which returns guidance from an advisor model. Its developer lists four complaints and matches each with a June 2026 change.

*"Advisor answers are slow and longer than we need."* A `max_tokens` parameter was added to the advisor tool on June 2, 2026. It belongs on the advisor tool definition, at `tools[].max_tokens`, and limits the advisor model's output per call. For workloads that can do without full-length advice, it lowers both latency and output token cost.

*"Responses carry search results that were already used."* On June 11, 2026, the tool versions `web_search_20260318` and `web_fetch_20260318` became available. Both add `response_inclusion`, a parameter for agentic workflows that drops consumed result blocks from the API response. Neither version needs a beta header.

*"Long calculations run into the cell time limit."* A code execution cell has 90 seconds to run. The version `code_execution_20260521`, also released on June 11, 2026, discloses that limit in the tool description, which lets Claude budget long-running cells. No beta header is required. The developer updates three `type` values:

```
code_execution_20260521
web_search_20260318
web_fetch_20260318
```

*"Our cost report counts every refused call."* As of June 2, 2026, the Claude API stopped billing a request that ended with `stop_reason: "refusal"` when Claude had generated no output. The developer removes those calls from the spending total and keeps refusals that followed generated output in a separate line, since the change did not cover them.